A memory's path can change, so retrieving, updating or deleting one relies on an identifier that survives such a change. For a memory (a text document in a memory store) managed with the Anthropic Terraform provider, that stable value starts with `mem_` and is unique to the memory. The `anthropic_beta_memory` resource exposes it as the read-only attribute `id`.